Only verified addresses get the weekly digest from a community-choir rehearsal planner. One singer who logs in with a Claude account changes their account email, and after a session renewal the planner copies the new address while leaving its verified flag on.

In signing in with Claude, a Beta Service whose behavior can change, a refreshed ID token has the account's current address when the refresh's scopes include `email`, but it never has `email_verified`. That absence shows nothing about verification. At each sign-in, the planner should store the address and whether the ID token included `email_verified`. After a refresh, the same address is treated as it was at sign-in, and a different address is treated as unverified. In Python:

```python
# at each sign-in
signin_email = claims["email"]
signin_verified = "email_verified" in claims

# after a refresh
verified = signin_verified and refreshed["email"] == signin_email
```